Support staff at a real-estate listing assistant export conversations from the admin panel, which renders the app's `Message` model objects as JSON. An engineer compares two exported turns, sees identical history, and cannot explain why the Claude API keeps discarding earlier reasoning.

The export is the wrong evidence. Preserved thinking's prefix check runs on the request as it was sent, and asks whether the conversation before each replayed `thinking` block is unchanged. When an app stores turns in ORM or domain objects and re-serializes them for the next call, that step can change the history. A capture rebuilt from those same objects hides exactly the re-serialization that the check catches.

Capture at the HTTP layer instead: record the outgoing request bodies as they leave for the Claude API, and compare consecutive requests from that recording.